Before the busy season, the developer of a point-of-sale add-on wants to know whether shop terminals will still connect to the Claude API after its certificates change to P-384 keys. He opened a Claude website in his laptop's browser, saw it load, and nearly called the job done.

That check used the wrong client. The test is to request `https://code.claude.com/docs`, which uses P-384, with the same client, proxy, and TLS settings used for Claude. For this product, that means running it from a terminal through the add-on's own HTTP code.

If the handshake fails with an error such as `wrong curve`, there are two fixes. Enabling TLS 1.3 is the recommended one, and the Claude API will require TLS 1.3 in the future. The alternative is to enable the P-384 curve, `secp384r1`. Keep existing TLS versions and curves enabled.